Kwame oversees legal work at a customer-support software firm. A new feature drafts replies for agents, and its requirements document describes this only loosely. He worries that the machine-learning questions will slip through because nobody spelled them out.

The launch-review skill in the product-legal plugin of Anthropic's claude-for-legal repository gives Claude two instructions for the moment it detects an AI component in a launch. It must flag the component, then run this command alongside the walk through the review framework:

```
/ai-governance-legal:use-case-triage [feature]
```

The `[feature]` placeholder stands for the feature under review. According to the skill, category 8 of its default framework handles the detail, and the flag exists so that the AI review is never skipped even if the PRD, the product requirements document, is vague. Generative content such as drafted replies is among the forms of AI that the skill checks for.